Capitalization decides whether a requirement word has a formal meaning in the 2026-07-28 Model Context Protocol (MCP) specification. A lowercase "should" or "may" falls outside the formal interpretation, while the all-capital forms fall inside it. The rule applies to "MAY", "OPTIONAL", "RECOMMENDED", "NOT RECOMMENDED", "SHOULD", "SHOULD NOT", "SHALL", "SHALL NOT", "REQUIRED", "MUST" and "MUST NOT". The convention that defines these capitalized terms is described in RFC 2119 and RFC 8174, cited together as BCP 14.